While tidying a cluster at a wind-farm operator, a site reliability engineer finds three unfamiliar workloads and wants to know what each does before touching them. All three relate to the turbine-data server that analysts use from claude.ai.

They form one install of the Claude Enterprise MCP tunnel stack, which links private Model Context Protocol (MCP) servers to claude.ai. An install is a single deployment of the stack, in a cluster or on a host, and a typical one has these parts:

- `tunnel-client` is the tunnel client. It uses a connect token to open outbound connections to Anthropic.
- `mcp-proxy` is the proxy. It looks at the hostname of each request and matches it to a route, which points to an MCP server.
- `setup` is the setup component. It manages the proxy's server certificate: it creates the certificate, and its scheduled runs renew it.